**Q:** I'm new to this. After our migration to Claude Enterprise, my daily scheduled task that tidies a reports folder moved to the cloud. Can I shut my laptop now and let it work on that folder without me?

**A:** No. Each run of a task that Claude Desktop moved to the Claude Enterprise cloud reaches the task's folders through Claude Desktop on your computer, which must be open. Through that connection, a run can read and change files in the task's folders and run commands on them in the sandbox on your computer. Be aware that the contents of files a run reads go to Anthropic, even though the move itself sent only the task's settings and the paths of its folders and files.